After a hotel booking site's developer told his coding agent to always use parallel helpers, it launched a batch of them to fix one typo in a button label, and another batch when he typed "thanks, looks good."

The standing consent text in Anthropic's orchestration mode example for the Claude API (Python, `claude-opus-5-6`) sets the default and its exceptions together. It sits in the description of `Workflow`, the tool that runs subtasks as parallel agents, and applies while a system message confirms the mode is on:

```python
"opt-in is standing. Author and run a workflow for every substantive task by default, "
"and lean toward verifying findings adversarially. Work solo only on conversational "
"turns or trivial mechanical edits. ..."
```

The typo and the thank-you match the two solo exceptions. Tracing a double-booking bug is substantive, so the text calls for a workflow, ideally with further agents checking the findings. That fan-out multiplies token usage.